Change requests at a ski-resort operator have a mandatory field: "side effects, and how to roll each one back." A developer is filing one to have the lift-status chatbot's Claude data encrypted with a key from the resort's own Azure Key Vault, and has typed "none."

That field needs an entry. On Claude Platform, attaching a customer-managed key (a key the customer holds in its own key management service) to a workspace can turn on Access Transparency for that workspace. Access Transparency can't be turned off, so there is no rollback step to list for it.

Detaching the key is no way out either, because attaching a key is permanent. The developer should note both points and make sure that the Organization Admin who attaches the key in the Claude Console has seen them beforehand.